**The `container` parameter in programmatic tool calling**

`container` tells a Claude API request which code execution container to use. It matters in programmatic tool calling, where a model-written script calls your tools, because a paused script resumes only in its own container. Whenever a response `m` has `m.container`, pass `container=m.container.id` on the next request. In this Python loop body, `timed_stream` is the latency cookbook's helper that sends the request and returns the message with timing marks, and `extra` holds additional request parameters.

```python
m, marks = timed_stream(**request, messages=history, **extra)
if m.container:
    extra["container"] = m.container.id
```